**How to set up group-level plugin access with the Plugins API**

Installation settings in the Plugins API control who can use a plugin owned by a Claude Enterprise organization. A setting covers either the entire organization or a single group. These steps gather what a script needs to manage a group's setting.

1. **Get a scoped key.** The endpoints require an Enterprise Admin API key. Ask the organization's primary owner to create it. `GET` endpoints accept the `read:plugins` scope, while `POST` and `DELETE` endpoints accept `write:plugins`.

2. **Look up the group ID.** Installation settings refer to groups by IDs that begin with `rbac_group_`. The group endpoints in User management supply these IDs.

3. **Find the plugin.** List the organization's plugins with `GET /v1/organizations/plugins` and note the ID you want.

4. **Read, then write.** Check current access with `GET /v1/organizations/plugins/{plugin_id}/installation_settings`. Set a value with `POST /v1/organizations/plugins/{plugin_id}/installation_settings/{target}`, and remove one with `DELETE` on that same path.

**If your organization uses a customer-managed encryption key.** Installation settings are unaffected when that key is unavailable, so step 4 works as it always does. Other calls in the same script may not. If the script also uploads plugins or downloads archives, those requests fail with HTTP `400` and the code `cmek_key_disabled` or `cmek_key_network_blocked`. Either code tells you that the encryption key cannot be used at the moment.

The customer-managed encryption key and the Admin API key are separate things. The Admin API key authorizes your requests, and the encryption key protects plugin version content. The remedy for the two `cmek_` errors is restoring the encryption key, which clears them.